**Claude Security plugin: contents of a vulnerability report**

The Claude Security plugin's security policy lists what a report about a vulnerability in the plugin should contain, and asks reporters to include what they can of it. There are four items:

- the plugin version, taken from `.claude-plugin/plugin.json`
- the reporter's platform and Claude Code version
- reproduction steps
- the impact that the reporter believes the issue has

The plugin runs inside Claude Code and scans codebases for vulnerabilities.